A vendor-link application to Anthropic, for zero data retention or Enterprise Frontier Safeguards (beta) on Claude requests, draws most of its answers from other teams, so they should be asked early. Legal gives the legal name, addresses, registration country, number and date, and the majority owner with any record of ownership. Finance gives at least one public figure (revenue, valuation, funding raised, or number of employees) with its source. Cloud admins, Product and Security contribute too. The applicant adds a government ID and selfie only if not yet identity-verified in the Verification Portal. Public bodies and universities give different details.